Top-level `cache_control`, the field that turns on automatic caching in the Claude Messages API, puts the cache breakpoint on the last cacheable block. When that block changes on every request, such as a timestamp plus user message after static context, automatic caching yields no hits. An explicit breakpoint on the last static block is the right choice for that structure:

```json
{
  "model": "claude-opus-5-6",
  "max_tokens": 1024,
  "system": [
    {
      "type": "text",
      "text": "Static warehouse procedures ...",
      "cache_control": { "type": "ephemeral" }
    }
  ],
  "messages": [{ "role": "user", "content": "Time: 09:42. Which dock is open?" }]
}
```